**Q: On my Mac, my Claude Code subagent's validation hook isn't stopping anything. I figured a broken hook would at least block the call. What did I miss?**

Check the file's execute permission first. On macOS and Linux, a hook script must be made executable. Otherwise the hook fails instead of blocking anything. For a `PreToolUse` hook, which validates a tool call before it executes, with the command `./scripts/validate-readonly-query.sh`, run:

```bash
chmod +x ./scripts/validate-readonly-query.sh
```

Then test it. If the script is meant to reject SQL write keywords, ask the subagent to run an `UPDATE` statement. A working script exits with code 2, Claude Code blocks the command, and the subagent sees the message that the script wrote to stderr.